**Do I have to upload anything before Claude can use a Skill for Word or PDF documents?** *New to the Claude API, and I can't find where I'd get an ID for it.*

No Skill upload is involved. Anthropic Skills are Agent Skills that come pre-built, are maintained by Anthropic, and are available to all users. Their IDs aren't generated; they are short names: `pptx`, `xlsx`, `docx`, and `pdf`.

Set `type` to `anthropic` and put the short name in `skill_id`. Here is the `container` argument in Python for the Word Skill:

```python
container={
    "skills": [{"type": "anthropic", "skill_id": "docx", "version": "latest"}]
}
```

Swap in `pdf` for PDFs. The Messages API request must also list the code execution tool in its `tools` array.